Open discussion and a question-and-answer period with the speaker are part of every session in one claude.com webinar series. Sessions also bring lessons from people who currently run large engineering teams, along with clearly stated learning objectives that an attendee is free to apply, evaluate or argue with. This three-part format belongs to the Guest Lecture Series: Leadership in Engineering.